The session join pattern for the Zoom Video SDK on Windows, as documented in the Zoom plugin in Anthropic's `knowledge-work-plugins` repository, has four ordered stages. First the application initializes the SDK, a stage labeled InitSDK. Second it registers a delegate, the object that receives SDK callbacks, through `addListener`. Third it calls `joinSession`, passing a JWT as the token. Fourth the SDK invokes the delegate's `onSessionJoin` callback, which signals that the session has been joined.